**From a finished desktop driver to a running agent**

Three steps remain after writing a Python driver for Claude's beta computer toolset: open it, give it to the loop, and iterate over the messages. Because this driver, a `BetaAbstractComputerToolset20260801` subclass named `MyDesktop`, has `type` and `key` methods, it must get a `confirm` callable. That callable uses `ask_user()`, which you write to put the question to a person, and `display` is your wrapper around the desktop. With `client` as an `Anthropic()` instance, the loop comes from `client.beta.messages.tool_runner`:

```python
with MyDesktop(
    display,
    confirm=lambda context: ask_user(f'Allow the "{context.member}" tool?'),
) as desktop:
    runner = client.beta.messages.tool_runner(
        model="claude-opus-5-6",
        max_tokens=1024,
        tools=[desktop],
        messages=[{"role": "user", "content": "Open the text editor."}],
    )
    for message in runner:
        print(message)
```